**Switch to org view** is the control in the Claude for Government admin portal that lets a tenant administrator get to an organization's Config page and act on that organization's behalf. After selecting it, the administrator chooses the organization and then goes to **Settings > Config**. The page that opens works the same way as the tenant-level Config page and carries the same list of product settings.